**Questions and answers about Blaze SQL in the Claude marketplace**

*What is the plugin for?*
Blaze SQL, written BlazeSQL in its description, connects Claude to a company's database or data warehouse. Its marketplace listing says that Claude can then query that data with all the context necessary for correct answers.

*Which systems does it connect to?*
The listing's description names Snowflake, BigQuery, Redshift, Microsoft SQL Server, Azure SQL Database, PostgreSQL, MySQL, AWS Athena, MariaDB, SQL Anywhere, Databricks, ClickHouse, Oracle and SAP HANA. Its summary line adds Microsoft Fabric and Azure Synapse.

*How many tools does it give Claude?*
There are twelve. Four have names that begin with `list_`: `list_dashboards`, `list_saved_queries`, `list_schemas` and `list_tables`. Two begin with `read_`: `read_dashboard` and `read_saved_query`. Two begin with `search_`: `search_dashboards` and `search_saved_queries`. The remaining four are `describe_tables`, `execute_sql`, `graph_sql_result` and `suggest_schema_context_update`.

*What role does the listing claim for Claude?*
It claims that BlazeSQL turns Claude into an "enterprise-ready AI Data Analyst for reliable self-service across your entire company." Comprehensive access controls, observability and context management are the features that it cites for this.

*Which report formats are mentioned?*
Custom PDF reports and interactive HTML reports are both named, along with scheduled reports. They belong to what the listing calls a comprehensive Business Intelligence layer, which is also said to enable visualization, dashboards, advanced statistical analysis and predictive analytics.